The prerequisites for workload authorization grants (WAG), a beta feature that gets per-agent OAuth access tokens in self-hosted Claude Managed Agents, number five:

* Every server runs the latest release.
* The deployment has an issuer and a signing key that it shares with no other deployment.
* The authorization server fits the feature, or it's Keycloak, the open-source server, with extra setup.
* The MCP server uses the streamable HTTP transport, and its URL is `https` and contains neither a query nor `%`.
* An API client points at your server.